# Code review: an organization inventory and cleanup tool in Rust

The change under review lists four beta organization resources with the Anthropic Rust SDK. Deletion is planned as a follow-up.

```rust
let hooks = client.beta().organization().webhooks()
    .list(hook_params).await; // WebhookListParams
let groups = client.beta().organization().claude_code().managed_settings()
    .rbac_groups().list(group_params).await; // RbacGroupListParams
let channels = client.beta().organization().claude_tag()
    .slack_channels().list(channel_params).await; // SlackChannelListParams
let spaces = client.beta().organization().telemetry_destinations()
    .workspaces().list(space_params).await; // WorkspaceListParams
```

**On `hooks`:** this is `GET /v1/organizations/webhooks`, returning `Page<BetaOrganizationWebhookEndpoint>`. The cleanup call will be `delete(WebhookDeleteParams)`, a `DELETE` on `/v1/organizations/webhooks/{webhook_endpoint_id}` that returns `BetaDeletedOrganizationWebhookEndpoint`.

**On `groups`:** `GET /v1/organizations/claude_code/managed_settings/rbac_groups` covers the Claude Code managed settings of role-based access control (RBAC) groups, and it yields summaries as `Page<BetaClaudeCodeRbacGroupManagedSettingsSummary>`. Cleanup is `delete(RbacGroupDeleteParams)` on `/v1/organizations/claude_code/managed_settings/rbac_groups/{rbac_group_id}`, returning `BetaDeletedClaudeCodeRbacGroupManagedSettings`.

**On `channels`:** the Claude Tag Slack channels come from `GET /v1/organizations/claude_tag/slack_channels` as `Page<BetaClaudeTagSlackChannel>`. Watch the word order in the follow-up. `delete(SlackChannelDeleteParams)` sends `DELETE /v1/organizations/claude_tag/slack_channels/{id}` and returns `BetaClaudeTagDeletedSlackChannel`, with `Deleted` after `ClaudeTag`, unlike the two types above that begin with `BetaDeleted`.

**On `spaces`:** the path `GET /v1/organizations/telemetry_destinations/{destination_id}/workspaces` is scoped to one telemetry destination and returns `Page<BetaTelemetryDestinationWorkspace>`. This resource has no `delete`. Besides `list`, its methods are `add` and `remove`.